**The `content_block_start` for `bash_code_execution` has an id and a name, but where's the command?**

It follows in the next events. When you stream a Claude API request that uses the code execution tool, the opening event announces a `server_tool_use` block and identifies the sub-tool, here `bash_code_execution`. The sub-tool's input is then sent as partial JSON in `content_block_delta` events whose delta type is `input_json_delta`:

```sse
event: content_block_start
data: {"type": "content_block_start", "index": 1, "content_block": {"type": "server_tool_use", "id": "srvtoolu_xyz789", "name": "bash_code_execution"}}

event: content_block_delta
data: {"type": "content_block_delta", "index": 1, "delta": {"type": "input_json_delta", "partial_json": "{\"command\": \"python analyze.py\"}"}}
```

The Bash command sits inside `partial_json`. In this example the whole input fits in one delta, but the input is delivered in pieces, so collect the fragments before you treat them as finished JSON.